# Five mistaken assumptions about Plugins API fields

The Plugins API lets Claude Enterprise organizations inventory and manage their plugins. Each assumption below leads to a bug in code that reads the plugin object.

**"`manifest_version` repeats the manifest's `version` exactly."** One leading `v` or `V` is dropped, turning `"v1.4.0"` into `"1.4.0"`. The field is `null` when the remainder starts with a non-digit (as `"latest"` does), when there are more than 64 characters, or when characters other than ASCII letters, digits, `.`, `+`, and `-` appear. A version that was not recorded also reads `null`.

**"The API rejects a bad or repeated version string."** An upload is never refused because of its `version`, and `manifest_version` is not unique.

**"`description` fits in 500 characters."** An uploaded manifest allows 500, but the field can carry the full `description` of one of the plugin's skills. It may then be longer, and it may not match `.claude-plugin/plugin.json` in the files you download.

**"Every plugin has an organization-wide installation value."** Only plugins whose `owner` is `{"type": "organization"}` do. For them, `organization_installation_preference` holds the value and `organization_installation_preference_inherited` tells you whether it comes from the marketplace's default. When `owner` is `{"type": "user", "user_id": "user_..."}`, the plugin is in a member's personal marketplace and both fields are `null`.

**"Any wrong plugin ID gives `404`."** The status depends on what is wrong. A `plugin_id` missing the `plugin_` prefix produces `400`. `404` is the response for an ID that has the prefix but is absent from the organization's inventory.